`content.input` on a `tool_use` block is where the structured result sits in the April 2024 Claude Cookbook recipe "Extracting structured JSON using Claude and tool use". The Python code loops over `response.content`, the blocks that Claude returned, and picks the one whose `type` is `"tool_use"` and whose `name` matches the tool. No function implementing the tool is ever run; the tool call's input is itself the output.

```python
for content in response.content:
    if content.type == "tool_use" and content.name == "print_summary":
        json_summary = content.input
        break
```